Marta, a product manager for a sales coaching app, is drafting a list of the moments in a Zoom call's life that her team could respond to. She needs the exact names so her developers can plan their handlers.

The WebSockets event reference in the partner-built Zoom plugin, part of Anthropic's knowledge-work-plugins repository, lists nine meeting events. Three concern the scheduled meeting itself: `meeting.created`, `meeting.updated` and `meeting.deleted`. Two mark its beginning and end: `meeting.started` and `meeting.ended`. Two follow attendees arriving and departing: `meeting.participant_joined` and `meeting.participant_left`. The last two cover screen sharing: `meeting.sharing_started` and `meeting.sharing_ended`.

Each name is the string that arrives in the top-level `event` field of a Zoom WebSocket message. Cloud recording is listed separately in the reference, under recording events such as `recording.started`, so Marta gives it its own heading in her plan.